To pick how long cached prompts should live, the developer of a tutoring app on the Claude API computed one number: the average time between the end of a response and the student's next message. The app still misses the prompt cache more often than that number suggests.

Two things are wrong with the measurement. First, the TTL (time to live, the period a prompt cache entry stays usable) should be judged against start-to-start gaps between requests, because generation time counts against the TTL. Time spent generating a long explanation uses up part of the window. Second, the decision should come from the distribution of gaps, not their average. The 1-hour duration writes at 2x instead of 1.25x and pays only through prevented misses, so what matters is how many gaps it would actually rescue and how many exceed an hour anyway.